The official Excalidraw MCP app for Claude, which creates interactive hand-drawn diagrams in Excalidraw, provides five tools. Its Claude marketplace listing gives them in this order:

- `read_me`
- `create_view`
- `export_to_excalidraw`
- `save_checkpoint`
- `read_checkpoint`

Two of the five names refer to checkpoints, namely `save_checkpoint` and `read_checkpoint`.